**Q: I'm designing a data model to store Claude's source references for PDFs. What fields come back in each one?**

With the citations feature enabled on a PDF in the Claude API, each citation (a reference from one of Claude's claims to a part of your document) contains these five fields:

- `cited_text`: the exact text from your document that supports Claude's statement
- `document_index`: which document Claude is referencing
- `document_title`: the title you assigned to the document
- `start_page_number`: where the cited text begins
- `end_page_number`: where the cited text ends

The two page number fields apply to PDF documents. If your application also sends plain text sources, their citations give character positions instead of page numbers, so leave room in your model for that difference.